Explaining how a store is pacing against a comparable period, or pinning a shift in a metric on a particular segment, can be backed by queries that only read data and must stay within a budget for time and size. The blueprint's retail example runs such queries over a SQL view. The component responsible is the optional analysis delegate of the merchant agent, the operator-facing agent in the open-source Claude for commerce blueprint.